**`/changelog` in Claude Code**

`/changelog` lets you browse and search the release notes for each version of Claude Code from inside a session. It has one alias, `/release-notes`, which does the same thing. The command requires Claude Code v2.1.345 or later, and like any command it must come at the start of the message.

```
/changelog
```